**`CompleteResult` examples (MCP 2026-07-28)**

`CompleteResult`, the Model Context Protocol (MCP) server's result for `completion/complete`, can describe a partial list or a full one. In a partial result, three of ten available options are sent and `hasMore` is `true`:

```json
{"resultType": "complete", "completion": {"values": ["python", "pytorch", "pyside"], "total": 10, "hasMore": true}}
```

With a single match, `values` has one string, `total` is 1 and `hasMore` is `false`:

```json
{"resultType": "complete", "completion": {"values": ["flask"], "total": 1, "hasMore": false}}
```